# Design note: guard refusals that reach a mod's code or Claude

A Claude Code mod is plugin code loaded as a hooks module. The built-in guard in Claude Code can refuse a mod, one of its answers, or one of its calls, and some of its messages name the option an organization's administrator sets to change the rule. This note covers three refusals and where each one appears, so a mod's author knows where to read them.

## Setting environment variables

`$.env.set` throws when a mod tries to change an environment variable the guard refuses. The error contains `is not for plugins outside policy to change`. The remedy is to remove that `$.env.set` call from the mod.

## Registering tools

`$.tool.register` can throw an error containing `would be named as a tool of one of the organization's servers`. A name clash is one cause: the plugin's name matches the name of one of the organization's MCP servers or plugins. Resolving it takes two changes, a new plugin name and an update to any hooks that match the tool's old full name. When the error survives the rename, an administrator should be asked whether `managed-mcp.json` is readable and valid.

## Approving calls

A mod's approval doesn't guarantee that a call runs. If the guard fails while checking a call that a mod approved, it refuses the call. The text `the rules and hooks in your settings could not be checked for this call, so it is refused` is then the reason Claude reads for the denied call.

| Refusal | Where it appears |
| :- | :- |
| Refused environment variable | The error `$.env.set` throws |
| Refused tool name | The error `$.tool.register` throws |
| Failed check on an approved call | The denial reason Claude reads |